How does a team serving Claude to millions of developers raise quality and lower costs at the same time? That question was the subject of a Code with Claude session about GitHub's Copilot team, covering caching, harnesses and advisors for building on Claude at GitHub scale. The people who explained the team's approach were Anthropic's Brad Abrams and GitHub CPO Mario Rodriguez.